A frontend developer at an online furniture shop spends most of the day working with Claude Code in a terminal. When customers behave oddly on the site, she has to switch to a separate recording and analytics tool, click through filters and then come back to her code. She wants to put her questions about those recorded visits in plain English, from the place where she already works.

Her team records visits with LogRocket, and the Claude plugin marketplace lists a LogRocket plugin that fits the need. It connects Claude Code to LogRocket so that she can query four kinds of data using natural language: session replays, metrics, issues and user behavior. She installs the plugin and asks Claude about her LogRocket data in ordinary sentences.